**Q: I'm about to publish my first Claude Code plugin and I hand-wrote `hooks/hooks.json`. Can I check for a stray comma or missing brace before other people install it?**

Yes. Claude Code has a validation command that catches JSON syntax problems in `hooks/hooks.json`. Run it in your shell and point it at the plugin's directory:

```shell
claude plugin validate <plugin-directory>
```

It's worth running before you publish because invalid JSON stops the plugin's hooks from loading. The failure then appears in the `/plugin` **Errors** tab or in `claude plugin list` as a message such as `Couldn't load hooks from <path>`, `Failed to load hooks from <path>`, or `Hook load failed`.